**Q: I have the ID of one skill. How do I fetch just that one from the Claude API?**

Use the Get Skill endpoint. Send `GET /v1/skills/{skill_id}` and put your skill's ID in place of `{skill_id}`. The Claude API answers with a single Skill object describing that skill. On Anthropic's own host, the full URL looks like this:

```
GET https://api.anthropic.com/v1/skills/skill_01JAbcdefghijklmnopqrstuvw
```

The ID above is only a sample value, so substitute your own. The method is GET, and the ID goes in the path of the URL. A successful call returns HTTP 200 with the Skill object as JSON.